**Question:** I keep a spreadsheet of which Claude model and effort combinations failed our eval. We've since rewritten the prompt. Are the red rows still red?

**Answer:** Not necessarily. Pass/fail verdicts on cheaper cells (a cell being one model at one effort level) expire when the prompt changes, because cleanup can make a failing cell viable. In one measured migration, the mid tier's low-effort cell scored 0.64 under the dated prompt and 0.98 after a cleanup driven by reading transcripts on the frozen model. You don't need to redo the whole sheet. An eval-driven cost search retests just one cell after the prompt work: one effort notch lower, or one model tier lower at the effort that just passed.